The git status snapshot is a piece of built-in context that Claude Code can supply when a session starts. In the Claude Agent SDK it is absent in three setups: the minimal default prompt, which applies when `systemPrompt` (TypeScript) or `system_prompt` (Python) is not set; a custom `systemPrompt` string; and a custom main-thread agent that has its own prompt.